A restart the night before the update takes down a bowling league's scheduling agent. Earlier that day, its maintainer had added a setting meant for the next version to the live configuration.

With self-hosted Claude Managed Agents, the old release doesn't start when it finds a setting that it doesn't support. Release-specific changes for the upgrade to 0.20.0 therefore go only into the new release's files. They are still made before the maintenance window, unless an individual item gives different instructions.

Placement depends on the kind of setting. Server settings go in `compose.config.yaml` on Docker Compose, and under `server.config` in the server values file (`cma-server-values.yaml`) on Kubernetes. Change items marked Kubernetes refer to chart values, and those sit outside `server.config`.